**Q: My Claude Code skill keeps firing on requests that have nothing to do with it. Is trial and error on the wording my only option?**

No. The skill-creator plugin includes description tuning, aimed at the `description` that Claude matches requests against. It generates two sets of prompts, ones that should trigger the skill and ones that should not, and measures the hit rate across them. When the skill activates on the wrong requests, the plugin proposes edits to the description. That gives you a measurement to work from in place of guesses. In a terminal session, install it with `/plugin install skill-creator@claude-plugins-official`.